**Handling a new `sub`**

A new `sub`, the per-app user identifier in a Sign in with Claude (beta) ID token, means no account of yours carries it yet. Before creating one, check whether an existing account has the same email address, a check that depends on the `email` scope. If nobody has the address, present your privacy policy and your own terms, then create the account. If an account does have it, the `email_verified` claim decides whether a login is needed first. Finish by saving the `sub` on the new or existing account and starting your own session.